Noor's small agency relies on a service that @claude has no plugin for yet, and she has volunteered to build the connection. She needs an order of work.

The anthropics/claude-tag-plugins repository, where each SaaS service is its own plugin, lists six steps for adding a new one:

1. Copy an existing plugin directory as a starting point.
2. Update the manifest, `.claude-plugin/plugin.json`, with the new service's name, description and version.
3. Write `SKILL.md`, covering the connection guide, core operations, pagination and error handling.
4. Add reference docs under `references/` as needed.
5. Add executable scripts under `scripts/` if they make the skill richer.
6. Add a row to the plugins table in the root `README.md`.

Steps four and five are conditional, so Noor adds reference docs and scripts according to what her service calls for.